**A 403 after asking Claude to call AWS from a direct message**

Someone sends `@Claude` a direct message asking it to call AWS through an AWS role connected in Claude Tag. Because a direct message is a personal session, the request doesn't go through the federated connection. Claude reports HTTP 403, and the reason it gives begins with `request blocked: federated connections work only in agent sessions`. Seeing that reason tells you the request was made from a personal session.